**Q: So I've got the claude-quickstarts Modal demo running, the agent finishes its turn, and then what? Does the sandbox hang around forever, or does something shut it down?**

Two limits apply. The Modal self-hosted sandbox demo in Anthropic's claude-quickstarts repository uses the SDK's default idle policy. The runner, `sandbox_runner.py`, exits 60 seconds after a `session.status_idle` event that carries `stop_reason: end_turn`. Any other event resets the clock, so the exit happens only when those 60 seconds pass without another event.

Separately, the Modal Sandbox has a one-hour hard timeout. The agent's working tree is kept across sandbox restarts for the same session, because a per-session `modal.Volume` is mounted at `/workspace`.